Real-time data, higher rate limits and premium datasets, among them extended fundamentals and global exchange coverage, are what paid plans unlock for users of one market data connector in the Claude marketplace. Getting started does not require payment, because twelvedata.com offers a free API key. These terms apply to Twelve Data, the financial data connector for Claude.